Priya runs operations for a regional logistics firm, and every Monday she walks into meetings she half remembers. She knows there was a thread about the warehouse contract and a document someone shared, but finding them costs her the first ten minutes of each call. She wants an agenda and the background for all of next week's meetings, ready before the week begins.

Claude Academy has a use case for this called "Prep call look-ahead." It uses Claude Cowork to produce agendas and context for every meeting in the coming week, and it is listed as taking about 10 minutes. Priya connects her tools, points Claude at a folder for the week, and pastes in a prompt. Claude then goes through her calendar and writes a single week-ahead document that she can read on Sunday night.